**The same log check on a laptop stack and a cluster**

A developer building a meeting-notes assistant tests self-hosted Claude Managed Agents with Docker Compose and runs production on Kubernetes. A homemade script opens each server's output one at a time, and it works in only one of the two places.

One command per platform replaces it. On Kubernetes, this prints the end of every server's log:

```bash
kubectl -n cma-server logs -l anthropic.com/role=server --prefix --tail=20
```

Swap `--tail=20` for `--tail=-1` when the goal is to search the whole server log rather than its last lines.

On Docker Compose, go to the directory that holds `docker-compose.yml` and run:

```bash
docker compose logs migrate cma-server
```

That output combines the server log with the migration log, which records the database schema change that runs before the servers start.